# Lab notes: moving a console organization to Claude Code 2.1.129

These notes follow a team that signs in with an API key, connects several MCP servers, and opens pull requests through an MCP tool.

**Observation 1: `/mcp` gives more detail.** Since Claude Code 2.1.128 (May 4, 2026), the `/mcp` command has shown a tool count for each connected server. It also flagged servers that connected with 0 tools. One of the team's servers was flagged this way, which showed that a successful connection had not produced any tools.

**Observation 2: one server was skipped.** A warning appeared for a server named `workspace`. The cause was another 2.1.128 change: `workspace` became a reserved MCP server name, and existing servers using it are skipped with a warning. The team gave the server a different name.

**Observation 3: `--channels` needed one setting.** Version 2.1.128 made the `--channels` flag work with console (API key) authentication. This organization uses managed settings, so the exception applied, and its administrator had to set the following to enable it:

```
channelsEnabled: true
```

**Observation 4: the pull request metric included MCP activity.** The OpenTelemetry metric `claude_code.pull_request.count` had previously counted only PRs and MRs created by shell commands. In 2.1.129 (May 6, 2026) it began to count those created via MCP tools as well, so the team's MCP-created pull requests entered the total.

Observations 1 to 3 trace to 2.1.128, and only the metric change required 2.1.129.